# Questions and answers on the Browser Use Demo test suite

*What is being tested?*
The Browser Use Demo is a browser automation reference built on Claude, Playwright and Streamlit, published in Anthropic's claude-quickstarts repository. Its pytest suite is in `browser-use-demo/tests/`.

*Must a Streamlit server be running?*
No. Every Streamlit component is mocked, meaning replaced with a stand-in. That includes `st.session_state`, `st.chat_message`, `st.chat_input` and `st.stop`, plus the output calls `st.markdown`, `st.write`, `st.error`, `st.code` and `st.image`.

*How are Playwright, event loops and the environment handled?*
`BrowserTool` is mocked to avoid Playwright dependencies. The `asyncio` event loops are mocked for controlled testing, and `monkeypatch` mocks environment variables.

*Which edge cases does the suite target?*
They fall into five categories. Boundary conditions take in empty strings, lists and dictionaries, single item collections, None values and 100k+ character messages. Type mismatches include wrong types and invalid message structures. State inconsistencies include corrupted state, concurrent modifications and tools referenced but not in session_state. Error conditions span import errors, asyncio exceptions, environment variable errors, lambda evaluation failures and Base64 decode errors. Performance edge cases involve histories of 1000+ messages, content nested 100+ levels deep, circular references, and Unicode and special characters.

*What does a continuous integration job run?*
The test README gives three commands: install with extras, run the tests with XML and terminal coverage reports, and generate a coverage badge.

```bash
pip install -e ".[test]"
pytest tests/ --cov=browser_tools_api_demo --cov-report=xml --cov-report=term
coverage-badge -o coverage.svg
```